**I've got helper code, long docs and a few templates for an Agent Skill. Is there a standard place for each of those?**

There is. Besides the required SKILL.md file, the open Agent Skills specification defines three optional folders, as Anthropic described in a January 22, 2026 article:

- `scripts/` holds executable code.
- `references/` holds documentation that the agent loads on demand.
- `assets/` holds templates and other resources.

Helper code therefore belongs in `scripts/`, long documentation in `references/`, and templates in `assets/`. All three are optional, so a skill can leave out any it doesn't need. SKILL.md remains the one file that every skill must have.